**Q: We've tuned several shutdown flags on our Claude Code self-hosted runners, including the hook timeout. Does "drain wait plus 80" still hold, and do I add the drain wait on top of whatever gets logged?**

The 80-second figure holds only at default settings. After changing other shutdown settings, start one runner with your actual flags and read its startup line beginning `This runner needs up to`. Set the stop timeout, which is how long your supervisor waits after `SIGTERM` before killing the runner, to at least that number.

You don't need to add `--drain-wait-sec` again, because the logged number already includes the wait. If `--defer-shutdown-max-min` is set, use the larger number the runner prints next. Self-hosted environments are in public beta on Team and Enterprise plans.